**New to Claude Code here. It just printed "Recalled 2 memories" while working. What is that?**

That line comes from auto memory, the feature that lets Claude keep its own notes across sessions, such as your preferences and the corrections you've given it. Messages like "Recalled 2 memories" or "Saved 2 memories" indicate that Claude is reading or updating those notes: recalling is reading, and saving is writing. Auto memory is on by default in local sessions. To see what was stored, run `/memory` in the session, which lets you browse and open the memory files.